# Design note: starting and iterating the tool runner in Java, PHP and Ruby

The beta tool runner yields Claude's messages while running any tools that Claude requests. All three SDKs create it from the beta messages namespace, but each has its own way to register tools and loop. The snippets use Claude Opus 5.6 and assume a client plus weather and addition tools defined earlier.

Java registers tools one at a time on the builder of the beta `com.anthropic.models.beta.messages.MessageCreateParams`:

```java
BetaToolRunner runner = client.beta().messages()
    .toolRunner(MessageCreateParams.builder()
        .model(Model.CLAUDE_OPUS_5_6)
        .maxTokens(1024)
        .addUserMessage("What's 15 + 27?")
        .addTool(getWeather)
        .addTool(calculateSum)
        .build());

for (BetaMessage message : runner) {
    IO.println(message);
}
```

Each Java tool's function is a lambda, so `getWeather` can call an application object such as an API wrapper or database client, as in `weatherService.currentWeather(input.location, input.unit)`.

PHP passes named arguments, including a `tools` array:

```php
$runner = $client->beta->messages->toolRunner(
    maxTokens: 1024,
    messages: [['role' => 'user', 'content' => "What's 15 + 27?"]],
    model: Model::CLAUDE_OPUS_5_6,
    tools: [$getWeather, $calculateSum],
);
```

Looping is done with `foreach ($runner as $message)`. Checking `instanceof BetaTextBlock` finds blocks with `$block->text`, and `instanceof BetaToolUseBlock` finds those with `$block->name`.

Ruby expects instances of its tool classes:

```ruby
runner = client.beta.messages.tool_runner(
  model: Anthropic::Model::CLAUDE_OPUS_5_6,
  max_tokens: 1024,
  tools: [GetWeather.new, CalculateSum.new],
  messages: [{role: "user", content: "What's 15 + 27?"}]
)
```

The Ruby loop is `runner.each_message do |message| ... end`, and `block.is_a?(Anthropic::Beta::BetaTextBlock)` picks out the text blocks.